**`GuzzleHttp\Client` as the holder of the timeout for Claude calls**

`GuzzleHttp\Client` is an HTTP client that the Claude API PHP SDK accepts through the `'transporter'` request option, and it is where a real timeout gets set. Its `'timeout'` value is in seconds. The SDK also has a `'timeout'` request option, but it doesn't enforce it, so that option has no effect alone. This client times out after 5 seconds and spells out the default of 2 retries:

```php
use Anthropic\Client;
use GuzzleHttp\Client as GuzzleClient;

$client = new Client(requestOptions: [
    'transporter' => new GuzzleClient(['timeout' => 5.0]),
    'maxRetries' => 2,
]);
```